HTTP 502 with a reason beginning `injection failed ("<connection name>")` on a Claude Tag request to AWS doesn't always mean a refused sign-in. When CloudTrail shows that the role's `AssumeRoleWithWebIdentity` event succeeded, or shows no new event because Claude reused credentials from an earlier sign-in, Agent Proxy, the component that signs requests with the role's credentials, couldn't sign this one, so it never left for AWS. The failure repeats for one kind of request, such as every S3 upload, while other kinds may still work. The connection name can be missing from the reason.